A freelance developer, Priya, gets a message from a client: people cannot join meetings on the site she built. The message contains nothing else, and she needs to decide what to ask before touching any code.

The Zoom plugin for Claude, in Anthropic's knowledge-work-plugins repository, lists quick questions for a Zoom Meeting SDK web join timeout or browser restriction error:

- Which browser and operating system are in use?
- Is the user behind a corporate proxy, VPN or firewall?
- Does the issue reproduce on a clean network, such as a mobile hotspot?
- Are any ad blockers or privacy tools enabled?
- Does the app use Client View (CDN `ZoomMtg`) or Component View (npm `ZoomMtgEmbedded`)?

Several questions concern the network, and the same reference names network blocks by organization policy as a common root cause. Priya can send the first four to her client and answer the last from her own code.